nCino Mortgage Admin MCP has a group of tools devoted to team members, one of the kinds of people that administrators can onboard through conversation with Claude. The plugin's Claude marketplace listing includes these five, named for creating, getting, changing the org of, disabling and enabling a team member:

```
ncino_mortgage_create_team_member
ncino_mortgage_get_team_member
ncino_mortgage_change_team_member_org
ncino_mortgage_disable_team_member
ncino_mortgage_enable_team_member
```